**A working curl command for daily Claude Tag spend per user**

*I'm new to the Analytics API. Could someone show me a full request for a week of Claude Tag spend, per person, per day?*

This call to the beta cost endpoint of the Usage and Cost Analytics API returns one week of Claude Tag spend, one row per Slack user per day. It needs a Claude Enterprise plan and a key with the `read:analytics` scope, stored here in `ANALYTICS_API_KEY`.

```bash
curl --globoff "https://api.anthropic.com/v1/organizations/analytics/cost?\
starting_at=2026-09-01T00:00:00Z&\
ending_at=2026-09-08T00:00:00Z&\
group_by[]=claude_tag_user_id&\
time_bucket_width=1d&\
products[]=claude-tag&\
limit=1000" \
  --header "anthropic-version: 2023-06-01" \
  --header "anthropic-beta: analytics-usage-cost-2026-08-24" \
  --header "x-api-key: $ANALYTICS_API_KEY"
```

`starting_at` and `ending_at` set the week, `time_bucket_width=1d` gives daily rows, `group_by[]=claude_tag_user_id` splits by Slack user, and `products[]=claude-tag` limits the report to Claude's usage in Slack.